A podcast producer records panel shows over Zoom with a Linux program. She wants one track with everyone together for a quick preview and a separate track for each guest for editing.

Both come from the same place in the Zoom Video SDK: raw audio arrives through the main event delegate, `IZoomVideoSDKDelegate`, the class registered with `addListener`. The Zoom plugin's Video SDK Linux guide in Anthropic's knowledge-work-plugins repository shows two callbacks:

```cpp
virtual void onMixedAudioRawDataReceived(AudioRawData* data_) override { /* Mixed audio data */ }
virtual void onOneWayAudioRawDataReceived(AudioRawData* data_, IZoomVideoSDKUser* pUser) override { /* Per-user audio */ }
```

The first delivers mixed audio, which suits her preview. The second delivers per-user audio together with the `IZoomVideoSDKUser*` it belongs to, so she can file each piece under the right guest.